**Feeding Claude Code through a shell pipe while running interactively**

Sending another command's output to Claude Code through a shell pipe while using interactive mode was marked as deprecated on September 13, 2025. Anyone whose workflow relied on that combination was affected from version 1.0.113 onward. The deprecated behavior was named as piped input in interactive mode, and no other mode was named in the deprecation.